The Get Skill Usage endpoint of the Claude API, which returns per-skill usage metrics, lists its query parameters `date`, `ending_date`, `filter[]` and `group_by[]` as optional. A minimal curl call leaves them out and sends just two headers, one for the API version and one for authentication:

```bash
curl https://api.anthropic.com/v1/organizations/analytics/skills \
    -H 'anthropic-version: 2026-10-21' \
    -H "Authorization: Bearer $ANTHROPIC_API_KEY"
```

The key stored in `ANTHROPIC_API_KEY` must have the `read:analytics` scope, and the organization must be on a Claude Enterprise plan.